A developer builds a chat-based assistant for a documentation team. A writer starts a conversation, and only later says which project to work on. The app then adds that project's GitHub repository to the live session, but the writing guidelines kept in its `.claude/skills` folder are never offered to the agent.

Claude Managed Agents discovers repository skills, the skill folders under a repository's root `.claude/skills` directory, in a single scan at session start. A repository added to a session that is already running is not scanned.

For the guidelines to be discovered, the repository must be mounted through the `github_repository` resource when the session starts, in a cloud sandbox. The app can ask for the project first, or begin a new session with the repository mounted once the writer has chosen.